# Who Handles Conversation Data in Claude Desktop on 3P

Claude Desktop on third-party (3P) is a deployment mode of Claude Desktop that routes all model inference through a provider that the organization configures. The app sends conversation content to that provider's inference endpoint, and what happens to the content after it arrives depends on which provider sits behind the endpoint.

**Google Cloud's Agent Platform and Amazon Bedrock.** The cloud provider sets the rules. Google Cloud governs data handling on the Agent Platform, and Amazon Bedrock governs it on Bedrock.

**Microsoft Foundry.** Claude models come in two hosting options, Hosted on Azure and Hosted on Anthropic, and the administrator picks one while configuring the model deployment in Microsoft Foundry. The choice does not change who runs the models. Under both options, Anthropic operates them and handles conversation data as an independent processor for Microsoft. Anthropic's data use terms apply to any use of Claude through Microsoft Foundry.

**Claude Platform on AWS and Claude Models on Google Cloud (Anthropic managed).** Although these two providers carry a cloud vendor's name, users' conversations are sent to Anthropic. Anthropic's Commercial Terms of Service govern them.

**The Anthropic API.** Claude Desktop on 3P can also call the Anthropic API directly. Anthropic then processes conversation data under the organization's own Anthropic agreement.

**An LLM gateway.** A gateway that the organization operates receives requests from the app and routes each one to an upstream provider. Data handling follows the upstream provider that each request reaches, so the gateway's routing decides which terms apply.